**Q: We ran dozens of test outcomes in Managed Agents last month while tuning a rubric. Are those transcripts still sitting there?**

Yes, unless you have deleted them. In Claude Managed Agents (beta), a session is a stateful resource, and its transcript persists until you delete it. That holds for sessions that ran an outcome, the feature where an agent revises its work until a grader confirms that it meets your rubric. Reaching `satisfied`, `failed` or `max_iterations_reached` ends the evaluation, but none of those results removes the transcript.

This persistence is part of the platform's data handling terms: Managed Agents is not eligible for zero data retention (ZDR), except for self-hosted Managed Agents under Legacy ZDR. If you no longer want the test transcripts stored, deleting them is up to you.